**Q: I'm writing my first Claude Code mod. When my handler gets called, can it only watch, or can it change things too?**

It can do more than watch. A mod is a plugin of JavaScript or TypeScript handlers, called hooks, and each hook has three options when its event fires. It can observe, noting what's happening and letting the event continue unchanged. It can rewrite, changing the event before it continues. Or it can answer, handling the event itself so the usual behavior doesn't run, such as refusing a command.

This `register.js` observes tool calls and rewrites the spinner text:

```javascript
let calls = 0

export function register(on) {
  on('tool.call', async ($, e, next) => {
    calls += 1
    $.ui.invalidate('ui.render')
    return next(e)
  })

  on('ui.render', { component: 'Spinner' }, async ($, e, next) => {
    return next({ ...e, props: { ...e.props, suffix: ' · tool calls: ' + calls + '…' } })
  })
}
```